**How to turn on a beta feature in the Anthropic TypeScript SDK**

Anthropic offers beta features ahead of general release so that developers can test new functionality and give early feedback. In the TypeScript SDK (`@anthropic-ai/sdk`), enabling one takes two steps.

1. Make the call through the client's `beta` property, which gives access to most beta API features. For messages, that means `client.beta.messages.create`.
2. Add the feature's beta header value, the string that identifies the beta, to the `betas` field of the request.

Context editing is one such feature, and its beta header value is `context-management-2025-06-27`. The following request to `claude-opus-5-6` enables it:

```typescript
const client = new Anthropic();
const response = await client.beta.messages.create({
  model: "claude-opus-5-6",
  max_tokens: 1024,
  messages: [{ role: "user", content: "Hello, Claude" }],
  betas: ["context-management-2025-06-27"]
});
```

Run this code on your own back end. A Claude API call doesn't belong in code that runs in a browser, even when the page is an internal tool, because any person able to open the page can lift the credential from its code and do whatever that credential permits.

The date in the beta header value is not the API version. Each Claude API request uses an API version, and the TypeScript SDK sends requests on the version that was current when its major version was released. SDK 1.0.0 is the first release on API version `2026-10-21`, and you reach a new API version by upgrading to a new major SDK version.